# Troubleshooting: 400 errors in multi-turn Claude API conversations

**Symptom.** A conversation works for several turns, then a request returns a 400 error. The model is one with preserved thinking: Claude Fable 5.2 or 5.1, Mythos 5.2 or 5.1, Opus 5.6 or 5.5, Sonnet 5.6 or 5.5, or Haiku 5.5.

**Background.** On these models, altering the system prompt, the tools or a past message can invalidate the thinking produced after it. Such a request fails the prefix check and can get a 400. The general remedy is to resend earlier content unmodified, append updates at the end, and retain them in later requests.

**Were thinking blocks dropped or reordered?** Compare the assistant turns you send with the responses you received. The full `content` array must go back in order. Inspect serializers, filters and stream parsers, which can break this. A thinking block with empty text must survive, because the encrypted reasoning lives in its `signature`. If the turn has a `fallback` block, it follows its own rule.

**Did injected context disappear?** Suppose your code adds an environment note at send time but saves only the user's words. The following request then differs ahead of the same thinking. Persist the added context with its message.

**Was a system message edited or deleted?** A mid-conversation `role: "system"` message stays in place once sent. Rewording or removing it invalidates later thinking. Add one only when something has changed.

**Is a system message in the wrong position?** Breaking the placement rules produces a 400 error. The message belongs after the newest user message, including one that carries tool results. It cannot be added while Claude's turn is the last one, so wait for the next user message.